**I went hunting on platform.claude.com for a Claude Enterprise admin key and came up empty. Am I on the wrong site?**

Yes. `platform.claude.com` is the Claude Console, while a Claude Enterprise organization is managed on claude.ai, and that is where you create an Enterprise Admin API key. With the primary owner or organization owner role:

1. Sign in to claude.ai.
2. Open **API** under **Organization settings** (https://claude.ai/admin-settings/api-access) and find the **Keys** section.
3. Click **Create key**, name the key, and select its scopes.
4. Click **Create**, then copy the secret, which is shown only once.

Decide on the scopes beforehand, since none can be added later. A key made this way works for that one organization only.